**classifier_category missing on older Claude Code versions**

*Q: We run a mix of Claude Code versions, all with `OTEL_LOG_TOOL_DETAILS=1`. Some machines send blocked `tool_decision` events with no `classifier_category`. Could the version explain it?*

Yes. `classifier_category` is the attribute on the `claude_code.tool_decision` OpenTelemetry event that names the policy or built-in rule behind an auto mode classifier block. It arrived in v2.1.301, with two gaps that closed later:

- Before v2.1.302, blocks decided by server-side classifier review never carried it.
- Before v2.1.323, blocks that named a policy didn't carry it.

On every version, the attribute also requires `classifier_verdict` to be `"block"` and a single name from the classifier that Claude Code recognizes, so some blocks on newer machines can still lack it.